**Q: Agent SDK app here. We inject today's ticket list into the system prompt each turn. The SDK handles history, so preserved thinking isn't my problem, right?**

In your case it is. Preserved thinking binds each `thinking` block to the `system` prompt, the `tools` and the earlier messages, so an edit to any of them invalidates the reasoning that follows. When the Claude Agent SDK manages the conversation history, there is nothing to migrate only as long as the system prompt you give it stays the same. Yours changes every turn, so you fall outside that exemption and should treat the prompt-building code as in scope on any model with preserved thinking. Applications whose history is managed by Claude Code, claude.ai or Claude Managed Agents have nothing to migrate.